**Q: If I understand it correctly, posting nothing but an interrupt to a Managed Agents session on Amazon Bedrock won't try to bring up the sandbox. Do I have that right?**

Yes. In the beta Managed Agents API on Amazon Bedrock, a Send Events request (`POST /anthropic/v1/sessions/{session_id}/events`) normally tries to start the session's sandbox when none is running. The exception is a request that holds only `user.interrupt` events, which makes no such attempt.

The word "only" matters. Once the request carries any other kind of event, such as a `user.message` alongside the interrupt, the exception no longer applies, and the request tries to start the sandbox if none is running.